`401 Unauthorized` can come back from Schwab's unrealized gain, tax lot, realized gain and cost-basis preference tools while every other Schwab tool answers. It happens when the advisor's login isn't entitled to cost-basis data. The Schwab read rules in Anthropic's Claude for Financial Advisors plugin tell Claude to treat it as the tool's error and quote it. Claude then marks the gain, lot, holding-period and cost-basis fields as not available. It must never work out a gain, a cost or a holding period from transactions or positions instead.